The team behind a code-review bot tracks Anthropic's investigation requests in a spreadsheet. Someone ticks "done" whenever a reviewer uploads an answer, which shows only that an upload happened. The developer wants a signal from Anthropic's side.

Enterprise Frontier Safeguards, currently in beta, puts one in the team's own storage. Each request to investigate a set of messages is a Safety Case, stored as a JSON file under `review-cases/` in the Case bucket (the Amazon S3 layout). The team replies with a response file in `review-responses/`. Once Anthropic reads a valid response, it rewrites the Safety Case file and sets `status.type` to `closed`.

The tracker can fetch the Safety Case file again and read that field. Because Anthropic checks for responses on a schedule, allow a day. To learn whether the response was received, the tracker should also read `status.reason` in the same file.